Whether this fragment is valid in a Claude API request depends on the API version:

```json
{"temperature": 0.5}
```

The value sits inside the 0.0-1.0 range that version `2023-06-01` requires, although some models, such as Claude Opus 5.6 and Opus 4.7, reject the parameter with a 400 anyway. A value outside that range is a 400 validation error there. No value passes once the mere presence of `temperature`, `top_p` or `top_k` counts as a 400 for all models, which is the rule under version `2026-10-21`.